An organization that leaves out a single security capability gives attackers a gap to exploit, according to Anthropic. Each capability covers a separate job: attribution and access control come from identity, a view of what happened comes from observability, and anomalies are detected by behavioral monitoring. Attacks at boundaries are prevented by input and output controls, recovery is made possible by integrity protections, and keeping to the speed of the threat falls to defensive operations. This division of roles appears in the guide "Zero Trust for AI Agents", which warns: "Skip one capability and attackers exploit the gap."